Web search and Web fetch were added under Connectors in Claude Desktop v5.11492.0 (2026-11-12) for third-party (3P) deployments, both in the + menu and in Customize > Connectors. Each person can set either one to Always ask or Blocked. These personal choices can't loosen what `builtinToolPolicy` or `disabledBuiltinTools` sets. On Bedrock, only Web fetch is listed.